**How to define and scope an AI agent in Asana**

These steps combine the advice in Anthropic's September 29, 2026 article on Asana's human-agent teams with its description of how Asana's agents are set up.

**1. Write the role first.** Before creating the agent, think about which jobs agents can do on the team. Write down the agent's purpose, its instructions, and the specific jobs it owns, as a manager would for a new hire's first quarter. Asana builds its agents around roles or types of work, for example content writer, insights analyst, project manager, work intake specialist, campaign analyst, or campaign coordinator. Each one comes with pre-built skills based on Asana's research into how its customers do that work, plus the integrations it would need, such as HubSpot or a document drive.

**2. Limit what it can reach.** Decide which projects and documents the agent can read, which applications it can access, and which actions it can take. Arnab Bose, Asana's Chief Product Officer, said "Asana is a contained work surface," where access can cover a specific set of projects rather than everything, a specific set of documents, or a combination of documents and apps.

**3. Account for who triggers it.** Agents fall under explicit access controls, as human users do. Asana says an agent's effective access is also bounded by the permissions of the person who triggers it.

**4. List users and admins separately.** Many people can work with the agent, but only a small, named group should govern its access and behavior.

Each agent's profile page lists its name and purpose, the people who can use it, its administrators, instructions, skills, integrations, and permissions.